Three guarantees keep input exchange in an asynchronous MCP task reliable: a client's `inputResponses` entry matches the request it meant to answer, repeated polls can be deduplicated without ambiguity, and a server can disregard answers to requests that are unknown or already satisfied. All three rest on the key uniqueness rule for `inputRequests`. Within a single task, a key MUST NOT name two different requests and MUST NOT be issued again once its response has been delivered. The Model Context Protocol Tasks Extension proposal SEP-2663 (2026-04-27) records the rule as accepted, without later protocol changes.